An engineering director reviewing the plan for a logistics codebase port balks at one line item: a few files will be translated twice, and both versions thrown away. He asks why the team would pay for work it intends to discard.

The stress-test prompt in Anthropic's Claude Code Migration Kit (`prompts/03-stress-test.md`) answers this directly. At that point the rulebook, the written porting rules, has never met real code. The prompt has Claude use a workflow to test it on a few real files, set by the placeholder `[3]`, before any fan-out, the large translation of the remaining files. Nothing translated in this step ships; rule changes are the only output that survives.

The prompt accepts the discarded work as the cost and cites the kit's RUN-NOTES: Run 1's bakeoff caught a both-wrong bug that would have replicated across the entire fan-out.